Why can you sign in to your unpublished Sign in with Claude OAuth app (beta) when the engineer next to you can't? New apps begin in testing, which admits a short list of people, and creating the app put you on that list. Working at the same company doesn't add anyone. Ask for the email address of the engineer's Claude account, type it in on the **Settings** tab, click **Add**, and then click **Save changes**. The Claude Console calls this list **Test users**.